The IP Counsel Plugin in Anthropic's claude-for-legal repository intentionally leaves patent claim drafting out of scope. It works well alongside a patent prosecution specialist but does not replace one. Its patent work is limited to freedom-to-operate triage, IP clause review in agreements, portfolio renewal tracking and infringement triage.